A scheduler at a payroll-software company wraps its session-creation call in `try`/`except` and logs success whenever no exception is raised. The log looks clean, yet the agent reports that the company's private code is not there.

The cause is a missing `authorization_token` on the `github_repository` resource in Claude Managed Agents (beta, header `managed-agents-2026-04-01`). Because the field is optional, the session is created first, and the clone of the private repository fails afterward. A successful create call therefore does not prove that the code arrived.

The fix is to pass a GitHub token with the `repo` scope, which cloning private repositories requires. In Python, the entry in the session's `resources` list becomes:

```python
{
    "type": "github_repository",
    "url": "https://github.com/org/repo",
    "authorization_token": "ghp_your_github_token",
}
```

A fine-grained personal access token with the minimum required permissions is the recommended kind.